`ask-caisey.md`, part of Anthropic's Claude for Financial Advisors plugin, covers the case where CAISey, CAIS's assistant, asks which household is meant and exactly one listed household matches the one Claude was handed. Claude replies once, in the same thread, with the name as CAISey listed it and nothing more, for example "The Vasquez Household." CAISey then answers the question first asked. The file states that this is not resolving identity: the household is the one Claude was handed, and the reply only tells CAISey which of its records carries that name.